# Review comments on a budget proposal that relies on Ultra API credits

A developer on Claude's Ultra plan linked a Claude Console organization to receive the plan's $200 monthly Claude Platform credit, then drafted the assumptions below. The organization has no purchased credits, has auto-reload off, and isn't invoiced through Anthropic sales. Each assumption gets a review comment.

> "The credits will pay for my daily Claude Code sessions in the IDE."

**Change this.** Interactive Claude Code is excluded from the monthly API credits, whether it runs in the terminal, an IDE, the desktop, or the web.

> "When I hit my limit in Claude Cowork, the credits extend it."

**Change this.** The credits sit apart from plan limits and don't alter usage limits in Claude, Claude Code, or Claude Cowork. They also can't be used for extra usage in those three products.

> "Our service on Google Cloud Vertex AI can draw on the same $200."

**Change this.** Claude on Amazon Bedrock, Google Cloud Vertex AI, or Microsoft Foundry is outside the credits. Claude usage in third-party apps that is billed through linked billing is excluded too.

> "If my app overspends, the excess goes on my Ultra bill."

**Change this.** Usage is never charged to the Claude plan. Because this organization has no other credits, API requests would stop once the $200 is gone and stay stopped until the next monthly credits arrive. To avoid the interruption, buy credits or turn on auto-reload in the Claude Console.

> "My own app calling the Messages API is covered."

**Approved.** The Claude API is among the uses that the credits cover.